The developer of a live sales-call helper has cached the prompt, streamed the replies and trimmed both input and output, yet suggestions from the Claude API still arrive after the conversation has moved on. What remains is the group of latency levers called tradeoffs: fast mode, effort, model choice, turning thinking off, and limits on the longest task.

Each of these buys seconds with something else, namely dollars, capability or answers. Because of that price, tradeoffs are tested last unless the product's requirements or its latency profile set a different order. Before adopting one, the developer should look up its current availability, parameters, limits and prices in the Claude Platform documentation for that lever. An eval run on realistic calls then shows whether the suggestions stay useful enough to justify the seconds saved.